A classification prompt can look finished and still fall short on real support tickets. For ticket routing built on the Claude API, quality is difficult to gauge without two steps: putting the prompt into a test production setting and running evaluations on it. Rounds of testing and optimization are often part of getting a prompt ready. The question of when the work is done is answered by the success criteria and thresholds the team defined beforehand, which determine production readiness.